**Troubleshooting: Claude memory is unavailable to a member of a Team or Enterprise organization**

*Symptom:* Claude no longer carries remembered context into new chats, and the member can't turn memory back on or see saved entries in Settings.

*Likely cause: an owner turned memory off.* The organization-wide setting in Organization settings > Capabilities is on by default, and Owners and Primary Owners can switch it off. Once it is off, Claude stops using and saving memory for every user, and users can't turn it back on for themselves. Viewing and deleting entries in Settings is also unavailable during that time.

*Fix:* An Owner or Primary Owner turns the setting back on. The shutoff didn't delete existing entries, so Claude can use them again, and they stayed in data exports throughout. One exception matters: a custom data retention period that covers chats keeps applying while memory is off. The member should then check the personal setting in Settings > Your Claude, because owners can't turn memory on for an individual user.

*Related symptom: some memory still works after the shutoff.* This is expected. The organization switch doesn't apply to Claude products that have their own memory, like Claude Tag and Claude Science, and some projects keep using their own project memory.

*Other cause: the organization isn't eligible for the new memory experience.* It isn't available to organizations with HIPAA or public-sector agreements. An organization with a custom data retention period that covers chats gets the new memory experience only when the new unified Claude experience is on.